To follow specification review, roadmap discussion, or app and host feedback for MCP Apps, look up `#mcp-apps-wg`. That name is both a Discord channel and the tag on the Model Context Protocol (MCP) community calendar, where entries link to the public agendas and notes. The meeting listed there runs for 60 minutes on a tri-weekly schedule, Wednesdays at 08:00 Pacific, and is the Working Session of the MCP Apps Working Group.